The `id` of a control in Security posture results from Claude Platform's Compliance API, such as `sso_enabled` or `directory_sync_enabled`, is identical across organizations and never changes. By contrast, `display_name`, `current_value` and `desired_state` are English display text, and their wording can change. `current_value` is `null` on a manual control or when no value was read. `desired_state`, the recommended value, is `null` when the organization has none for that control.